A developer at an event-ticketing firm is blocked from saving on the Security posture page in claude.ai and thinks of wiping the entry to start over. What wiping achieves depends on which message she got.

If the message says that the page no longer shows the comment for her organization, clearing the attestation does end the refusal. The cost is that it deletes the hidden comment, with no undo, and ends an attestation that is still in effect. The message itself asks her to contact the Anthropic account team before clearing.

If the message says that a comment couldn't be loaded, clearing might not end it, and the message can then still be on every attestation. Clearing would also permanently delete any comment on that attestation. In that case she reloads the page and leaves the attestation uncleared.